**Monitor-watch prompts in Claude Tag**

A monitor-watch prompt for Claude Tag is a Slack message that mentions `@Claude`. It gets pasted in the channel that receives the alerts from monitors, the automated checks in tools like Datadog or PagerDuty. Claude then checks the connected dashboards or investigates the alert. Progress updates appear in that thread while Claude works, and the findings land in the same thread. The channel needs a Monitoring connection for this to work.